A head of operations at a large logistics company has seen what Claude can do and wants to know where her company can look for finished tools built on it. She is shopping for an organization with many teams and a formal buying process.

The place that fits her question is the Claude Marketplace, which features Claude-powered tools for enterprise customers. The solutions offered there come from Anthropic's own customers, who sell on the Marketplace as partners.

Her route in depends on whether her company already has an Anthropic spend commitment. If it does, the company can apply some of that commitment toward Claude-powered partner solutions, and the first step is a conversation with its Anthropic account team.